Five minutes after a plugin's MCP server failed to connect in Claude Code, a mobile developer named Aiko opens a fresh session with `claude --debug` to capture the startup error. She opens `~/.claude/debug/<session-id>.txt` and can't find the error, because the server was never launched in that session.

This happens with a plugin's stdio MCP server. When a connection to that server failed less than 15 minutes before `claude --debug` was run, Claude Code doesn't start the server in the new session.

Aiko doesn't need to wait. In the debug session, she does the following:

1. She types `/mcp` at the Claude Code prompt.
2. She opens the server's menu and selects **Reconnect**, which starts the server.
3. She opens the debug log afterward to read what the server printed while starting.